**During sign-in, Claude Desktop on 3P opened a page in my regular browser, and it didn't use the proxy we pinned for the app. How do I control that part?**

Pages that Claude Desktop on 3P opens in the system browser, as some sign-in flows do, follow the browser's own proxy settings, which normally track the OS. The app's managed configuration keys `egressProxyUrl` and `egressProxyPacUrl` don't apply to them. You have two ways to pin the proxy for those pages. One is the browser's own policy, for example the `ProxySettings` policy in Chrome or Edge. The other is the device's network profile.